Sofia, a new QA engineer, was told that the team's meeting request is saved somewhere in Claude Code. She types `/`, scans the list for something starting with "book", and nearly misses the entry because it begins with another word:

```plaintext
/rooms:book_team_meeting (MCP)
```

This is how Claude Code's command list shows an MCP prompt, a saved message offered by an MCP server. The part before the colon, `rooms`, is the name the developers gave the MCP server when they connected it to Claude Code. The part after it, `book_team_meeting`, is the prompt's name, which the MCP Python SDK takes from the name of the function under `@mcp.prompt()`. The prompt's description appears next to the entry. Sofia picks it with the Tab key, types the date and presses Enter.